The permission mode in the Claude Code VS Code extension is the setting that controls when Claude asks for your approval. Its current value appears by name at the bottom of the prompt box, the area at the bottom of the chat panel where you write to Claude. Click that name and select another mode to switch. The choices include **Auto**, **Manual**, **Plan** and **Accept edits**.